**Minutes or hours, dollars or cents, Germany or DE**

Each of these pairs is a choice Claude can face when filling in a tool call: a duration measured in minutes or in hours, a price counted in dollars or in cents, a country given by name or by code. Claude never sees the code that would reveal which one the tool uses. Developers of an MCP server should therefore be especially careful when describing any tool input that has a unit or a format.